Running your evaluation on `claude-opus-5-6` at a single setting leaves a migration step unfinished. Repeat the run at several effort levels and compare. This applies to Messages API code from all ten starting models, including Claude Opus 5.5 and Claude Sonnet 5.6. Projects on Claude Opus 4.6, 4.5 or 4.1 are also told to replace thinking budgets with an effort level. The shared item in the Claude Opus 5.6 checklist is testing several effort levels.